**Four mistakes the comps-analysis skill warns against**

The comps-analysis skill in Anthropic's anthropics/financial-services repository instructs Claude on comparable company analyses, spreadsheets that compare peer companies. Several of its rules target a particular error.

**Pasting a computed margin.** Writing `cell.value = 0.687` in openpyxl freezes the result, so it stays unchanged when an input is revised. The skill calls a hardcoded margin "a silent bug waiting to happen". Its remedy is that every margin, multiple and statistic be an Excel formula referencing input cells, as in `cell.value = "=E7/C7"`, so that the spreadsheet model updates automatically.

**Merging before writing in Office JS.** If `.merge()` is called and `.values` is then set on the merged range, the call throws `InvalidArgument`. The cause is that the range still reports its pre-merge dimensions. Reversing the order avoids it: the top-left cell receives the value alone, and the full range is merged and formatted afterwards.

```js
ws.getRange("A1").values = [["TECHNOLOGY — COMPARABLE COMPANY ANALYSIS"]];
const hdr = ws.getRange("A1:H1");
hdr.merge();
hdr.format.font.bold = true;
```

**Relying on web search for figures.** Claude is told never to make web search a primary data source. The skill says that search results can be outdated, inaccurate or unreliable and that they lack the audit trails institutional-grade analysis needs. It credits MCP sources, which are data connectors, with verified data and proper citations.

**Cloning the example workbook.** The file `examples/comps_example.xlsx` is meant to show structural hierarchy, the expected rigor and principles such as clear headers, transparent formulas and audit trails. Reproducing its format or metrics exactly, copying its layout without regard to context, or using the same visual style for every audience are all listed as misuses.